**Tracking server-executed tool usage in a Managed Agents session**

How much a session has used server-executed tools, accumulated over every turn, is recorded by the Claude Managed Agents beta Sessions API as a `BetaManagedAgentsServerToolUsage` value. The data does not appear until server-tool tracking is available for that session, and the declared type permits null as well. Within the session usage object `BetaManagedAgentsSessionUsage`, the optional field that carries it is `server_tool_use`.